# Troubleshooting: `claude --worktree` fails before the session starts

In Claude Code, `--worktree` (or `-w`) creates a git worktree, a separate working directory with its own files and branch, and starts Claude in it. The errors below stop that step, and each has a different remedy.

**`Can only use --worktree in a git repository`**

The directory you ran the command in isn't a git checkout, and no `WorktreeCreate` hook (a hook that replaces the default git creation logic) is active. The fix depends on the folder:

- With no version control at all, run `git init`, create a first commit, then retry.
- In a checkout of another version control system, set up the hook that the message suggests.
- If you only want to work in the directory itself, start Claude without `--worktree`.

**`This repository is a partial clone`**

Claude Code couldn't fetch all the git objects required by the commit the worktree starts from. Find the sentence in the message that ends in `try again` and carry out the step it describes. Stay in the shell where you took that step, and either run `claude --worktree` or start `claude` there and ask for the worktree again.

**`belongs to a different repository` or `is a leftover worktree`**

Both wordings report one condition: git ties the directory for the worktree name you passed to some other location. Copying or moving a project can cause it. Pass a different name:

```bash
claude --worktree feature-auth-2
```

Removing the directory and reusing the original name is an option only when the directory has no work to keep and you didn't copy or move the project. After a copy or move, the same name can fail again with an `is already checked out` error.